To run one of Anthropic's Java SDK samples on a pre-25 JDK, change the wrapper and the print statements and leave the Claude API calls alone. Move the body into `public static void main(String[] args)` inside a class, then swap each `IO.println(...)` for `System.out.println(...)`:

```java
import com.anthropic.client.AnthropicClient;
import com.anthropic.client.okhttp.AnthropicOkHttpClient;

public class Example {
    public static void main(String[] args) {
        AnthropicClient client = AnthropicOkHttpClient.fromEnv();
        System.out.println("Client created");
    }
}
```

The edits are needed because the samples, with their bare `void main()`, are JDK 25 compact source files, specified in JEP 512.